Omar develops a research tool for a newsroom. It already merges embedding and keyword search, and the editors now want a search that specializes in the names of people and organizations. He fears rewriting the merging code.

The `Retriever` class in the multi-index RAG pipeline from the Claude Academy course on Claude with Google Cloud's Vertex AI avoids that rewrite. Its design is modular: each search index is implemented independently with the same API. A new search method, such as one specializing in named entity recognition or in specific document types, is added by implementing the same `search()` and `add_document()` interface.

The Python constructor is `__init__(self, *indexes)`, so Omar passes his new index alongside `VectorIndex` and `BM25Index`. The `Retriever` automatically incorporates the new index's results into the final ranking.